The example `RecordingManager` class in the Zoom plugin's cloud recording guide (for the Zoom Video SDK for Web) checks state before each action and throws an error if the action does not fit. `start()` has two checks:

```javascript
async start() {
  if (!this.canStartRecording()) {
    throw new Error('Cloud recording not available');
  }

  if (this.isRecording()) {
    throw new Error('Already recording');
  }

  await this.recordingClient.startCloudRecording();
}
```

`stop()` throws unless a recording is running or paused, `pause()` throws unless one is running, and `resume()` throws unless it is paused.